Looking up an incident, working with an on-call schedule or its overrides, or pulling reliability metrics are tasks that an AI agent can carry out through the Rootly API, the programming interface of the Rootly incident management platform. The same route reaches alerts, teams, services, workflows and retrospectives, for querying as well as for managing. What gives agents this ability is the Rootly MCP server, listed as the Rootly connector in the Claude marketplace.